**Q: I assumed "Act without asking" in Claude in Chrome just hid the prompts while some safety filter still reviewed each step. Is that right?**

No. That mode is now named "Skip all approvals" (Skip), and in it Claude doesn't pause to ask and nothing checks its actions automatically. The mode that reviews each action for safety in the background is a different one, "Automatically approve" (Auto).

Skip has one exception: Claude is built to ask before each use of a connector tool that you've set to "Always ask," and a scheduled task may finish without that tool. Because the automatic review is absent, use Skip only when you completely trust every action, connector, file, and app involved in the task.